Is the app a Zoom Video SDK custom session flow for Android, or is it Meeting SDK? A preflight check should settle that question first, confirming that it is the former. Session events, not meeting semantics, should be what drives the UI and state. Where a wrapper platform is involved, JS/native bridge synchronization must be checked as well. These items make up step 1 of the Video SDK Android 5-Minute Preflight Runbook in the partner-built Zoom plugin, hosted in Anthropic's `anthropics/knowledge-work-plugins` repository.